Priya maintains a Kotlin codebase and spends much of her day asking Claude about it. She wants Claude to see problems in the code as they appear, to jump to where a function is declared, and to know what type a value has, much as her editor does.

The Claude marketplace lists a plugin for this called Kotlin LSP. It provides real-time Kotlin code intelligence for Claude, and it does so through kotlin-language-server. The listing names four capabilities: instant diagnostics, go-to-definition, find references and type info. Those cover what Priya asked for: diagnostics report problems, go-to-definition locates a declaration, find references shows where something is used, and type info answers questions about types. To get it, she opens the Kotlin LSP page in the marketplace and selects "Add to Claude".